In Claude for Government, an organization whose **Analytics API** setting is off merely by default or because of the tenant's value stays readable by tenant usage keys (beta). What matters is what the organization saved on its own **Config** page. Saving **Tenant usage keys** as off takes it out of reach. So does saving **Analytics API** as off, provided the tenant hasn't locked that setting on and the organization hasn't saved **Tenant usage keys** as on. Such an organization is called excluded. Neither rule applies when the tenant locks **Tenant usage keys** on.